**Prediction exercise: what does the chart do next?**

Each situation takes place on an Amazon EKS cluster where Anthropic's `cma-sandboxes` Helm chart serves Claude Managed Agents (beta) sessions with default settings. Predict the outcome, then read the answer.

**Two users open sessions a minute apart. Do they share a pod?**
No. The chart's dispatcher polls the environment's work queue and gives each session a pod of its own, running under gVisor with its own filesystem and resource limits.

**The first user sends five messages. Where do they go?**
All five reach that session's sandbox.

**The user leaves for 20 minutes, then later for 45. What happens to the pod?**
The first gap is shorter than the 30-minute default of `sandbox.idleTimeout`, so the idle timeout doesn't stop the pod. The second gap stops it. The `/workspace` volume stays until the session ends, and the next message starts a pod on it.

**The agent searches its pod for the environment key. Does it find one?**
It doesn't, because the dispatcher alone holds that key.

**The agent uses a memory store, and the developer then plans to add a custom tool. Which works?**
The memory store works, with the default sync settings, since the pods run the `ant` CLI worker and support memory stores. Custom tools aren't supported in the chart's pods.